Copy-and-paste is how a pet-adoption site got its second Claude integration. The first streams animal profiles from `$client->messages`; the second streams adopter Q&A from `$client->beta->messages`. The developer asks whether the line that sets up the object collecting the final reply can be copied unchanged.

It has to change. In the Anthropic PHP SDK, `MessageAccumulator` builds a complete message from stream events, and it has two static constructors, each matched to the endpoint being streamed:

```php
use Anthropic\Lib\Streaming\MessageAccumulator;

// stream from $client->messages
$accumulator = MessageAccumulator::forMessages();

// stream from $client->beta->messages
$accumulator = MessageAccumulator::forBetaMessages();
```

The profile code keeps `forMessages()`, and the Q&A code takes `forBetaMessages()`. Any `instanceof` checks in the Q&A loop also change, since beta streams use the `Beta`-prefixed event and delta classes in `Anthropic\Beta\Messages`.